Every time her director asks a what-if question about the firm's properties, an investment analyst spends the morning pulling data out of Yardi by hand before she can begin to think about the answer. She wants to skip that step.

Yardi Virtuoso, a plugin in the Claude marketplace, addresses this chore. Its listing says that users can do three things without manual data extraction: ask complex operational questions, explore strategic scenarios, and perform analysis. The director's what-if question is a strategic scenario, so the analyst would put it to Claude in natural language, because the plugin is described as giving real-time access to Yardi data through Claude. As for what the answers rest on, the listing says that the work is "all grounded in accurate, enterprise-grade Yardi data." That description of quality is the listing's claim about Yardi Virtuoso.